The Admin API for Claude Enterprise, in the beta announced on July 14, 2026, covers groups and custom roles to different extents. For groups, it can manage the groups themselves and who belongs to them. For custom roles, the operation Anthropic lists is reading them. Requests for either one need this header:

```
anthropic-beta: ce-user-management-2026-07-13
```